The deal-sourcing skill in Anthropic's anthropics/financial-services repository sets four email draft guidelines for founder outreach. The subject line is short and specific and references the company or sector, not "Investment Opportunity". The first touch carries no attachments. The email includes a clear but low-pressure call to action (CTA). Claude drafts in Gmail if it is available and otherwise outputs the email as text for the user to copy.